**Choosing how to supply Claude Desktop on 3P settings to the console**

Replacing the entire configuration of Claude Desktop on third-party (3P) with a single nested JSON document is a job for the Admin API. Bringing in settings that are already saved in a configuration file is done by importing the file. Setting values one at a time means entering each in its own field in the browser. These are the three methods of writing values for the Enterprise Admin Console.